A junior lawyer is asked to spend days putting events in date order and wonders why this comes ahead of the drafting he was hired for.

The chronology skill in the litigation-legal plugin, part of Anthropic's anthropics/claude-for-legal repository, gives its reason directly: "Facts happen in order." It calls the chronology "the spine every narrative hangs on" and lists those narratives: the statement of facts in a brief, reserve memos, settlement memos, deposition prep and witness prep.

The skill's case for using AI is that building a chronology by hand is slow, while AI is good at structured extraction. It attaches a caveat: garbage in, garbage out. The skill pulls from the sources that the plugin's configuration declares and from whatever the user uploads, so the junior lawyer's useful work starts with checking that the right documents are declared or uploaded.